**Where QuickDesign keeps job state**

The BFF, the QuickDesign API backend that the QuickDesign CLI polls, is where job state lives. It is held in the `ugc_video_jobs` and `image_generation_jobs` tables. As a result, a job started from the CLI can be left for hours and picked up later. The CLI's README also states that result URLs, which are on R2 storage, don't expire.